**Tracking grant-funded preprints with Claude**

Funding officers and grant reviewers often need to know what research has come out of the grants that an organization awarded. Claude can find that work among preprints when the funding body, whether the European Commission, NSF or NIH, is identified by its ROR ID (an organization identifier). Within Claude's bioRxiv connector, the ROR-based lookup is handled by the `search_by_funder` tool.